**Three missed chances to lock a security key**

Each opportunity to lock a device's boot-time security key, the one its power-on code used for the lock-or-erase decision, was missed. First, the setting that would have protected the key was off when the key was initially saved. Next, the code writing it to the hardware carried that setting forward without correcting it. Finally, a separate safeguard able to lock the key later was never enabled. Anthropic's October 2026 article says the setting was tracked across two programs in two languages, during Booz Allen's work, by a Claude Mythos-class model.